**What does the initiating-coverage skill actually mean by "institutional quality"?**

It spells the term out as six standards. The initiating-coverage skill in Anthropic's financial-services repository, which builds equity research initiation reports, says all outputs meet the institutional standards of leading investment banks, naming JPMorgan, Goldman Sachs and Morgan Stanley. The six are:

- **Comprehensive**: meet all minimum requirements.
- **Detailed**: use specific data and examples, not generic statements.
- **Quantified**: lead with numbers and metrics.
- **Cited**: give proper sources with clickable hyperlinks.
- **Professional**: apply institutional-quality formatting.
- **Accurate**: verify and cross-check all numbers.

These standards cover all outputs of the workflow, not just the final report.